**Q: I figured the built-in file reader in Claude Managed Agents only handles plain text, so I was about to write a custom tool for PDFs and notebooks. Necessary?**

Not for reading them. The `read` tool in the prebuilt `agent_toolset_20260401` toolset reads a file from the local filesystem, and it isn't limited to text. It also handles images, PDFs and Jupyter notebooks, so both of your formats are covered once `read` is enabled.

Note that `read` works on local files. Content that sits at a URL is the job of a different built-in tool in the same toolset, `web_fetch`.